Someone designing Claude training has to decide what to teach first, and the answer depends on whether the team uses Chat, Claude Code or Claude Cowork. The overall structure of fluency is common to all three, but each rewards a different behavior at the start. When that one gateway behavior is present, the other measured fluency behaviors rise with it more reliably than with any other. Anthropic's AI Fluency Index calls this behavior the product's signature move and places it at the opening of a curriculum.